An infrastructure lead put a ready-made copy of a large repository on every machine that runs Claude Code sessions. In one environment sessions start almost at once, while in another, where each machine hosts several sessions, they still spend time writing out files.

The difference comes from `--capacity` on the runners of Claude Code self-hosted environments (public beta on Team and Enterprise plans); runners are the processes that execute cloud sessions inside your network. At `--capacity 1`, a runner checks out directly under `--base-dir`. It fetches the requested ref into its canonical clone, detaches `HEAD` and resets hard, which is near-instant when little has changed.

At a capacity above 1, the runner fetches into that clone and then checks out a separate worktree for each session. A pre-warmed clone there saves the download but not the checkout. For the fast reset, she runs every runner in the environment at `--capacity 1`.